**Surely a paid plan like Claude Pro or Ultra comes with HIPAA coverage? And Claude Code, since it's a developer tool?**

Neither does. HIPAA readiness is Anthropic's arrangement for organizations that handle protected health information (PHI) through the Claude API, and the Claude consumer products sit outside it. That exclusion names the Claude Free, Pro, Max, and Ultra plans, so a paid consumer plan is in the same position as the free one.

Claude Code is a separate exclusion: it is not covered under HIPAA readiness. Coverage applies to eligible Claude API features used by a HIPAA-enabled organization with a signed Business Associate Agreement (BAA), so PHI shouldn't go through Claude Code or a consumer plan on the strength of that agreement.